# How the `/math-proof:siege` Judge Builds the Closing Task

In the `/math-proof:siege` skill of the math-proof plugin, a judge sends queries to independent workers in rounds. From round ESC_ROUND on, while no complete proof or refutation of the [GOAL] claim is in hand, the Closing rule directs the wave at the missing statement, the single unproved claim the judge's chain still needs. The steps are as follows.

1. **Write one task file.** It requests a complete proof of exactly the missing statement, or an explicit counterexample to it.
2. **Quote the statement verbatim**, as the running summary words it.
3. **Splice in prior results.** Each result the statement may rest on goes in full, proof included, taken from the answer files with cat or sed and never paraphrased.
4. **Include the chain's derivation of the [GOAL]**, so that the worker sees what the statement is for and can report a flaw in that derivation.
5. **Add the judge's sketch** as a suggestion the worker is free to discard.
6. **Rule out partial answers explicitly.** A proof for only some cases, such as a sub-class of objects or a sub-range of parameters, does not answer the question, though it should be reported if nothing more was found.
7. **Save as q1 and copy byte for byte with cp to q2 and q3.** The skill reasons that independent attempts at one well-posed statement are worth more here than one attempt each at three statements. All three begin with this line:

```
kind: attempt
```

8. **Fill most of the remaining cap** with self-contained queries on the same statement. Each is another identical copy or is genuinely different: a named approach absent from 'Tried so far', a listed approach continued from its spliced-in partial result, the hardest step of the sketch posed alone, or a raised obstruction to overcome or sharpen into a counterexample.